**Q: Are the token counts in the Token Weather band guesses? If they aren't, where does the mod get them?**

They are real figures. After each main-loop turn, the Token Weather mod for Claude Code calls `$.session.usage()` and reads the `context` value, which has three fields it uses:

- `tokens` is the input tokens the last response was answered over, counting uncached, cache-written and cache-read tokens together.
- `window` is the context window of the session's model.
- `percent` is `tokens` over `window`.

In the example reading of `134.4k / 200k` at 67%, 134.4k comes from `tokens`, 200k from `window`, and 67% from `percent`.